Signed thinking on the Claude 5.5 models covers the system prompt and the tool list in addition to the earlier conversation, the anthropics/commerce-agents deployment guide warns. Two situations call for action: a release that changes the system prompt or the tool list, and a conversation that an earlier model compacted and that then returns to a 5.5 model. In either case the deployment should start a new session or drop the stored `thinking` blocks, because the API can refuse them otherwise.